# Engineering diary: wiring a ticket tagger to the Claude API

**Monday morning.** The tagger needs to send support tickets to Claude. I almost asked for an Admin API key, but that kind manages an organization. Calling Claude takes a Developer API key, a secret created in the Claude Console.

**Monday, later.** In the **Create key** dialog I hovered over **Not linked** under **Linked account**, thinking a key tied to nobody sounded tidy. That option makes a legacy workspace key, and this is a brand-new integration, which is exactly the case where it shouldn't be used. I picked my own name instead and got a personal key.

**Monday afternoon.** **Scope** sets the workspace the key works in. The tagger lives in one workspace, so I selected it. Then I ran this in bash:

```bash
export ANTHROPIC_API_KEY="sk-ant-..."
```

Both the SDK and the CLI read that variable automatically.

**Tuesday.** I opened a fresh terminal and the variable was gone. The `export` command covers only the shell session where it runs. I set it again from the secrets manager and noted that persisting it across new shells is a separate setup task, as is setting it on my teammate's Windows laptop.

**Wednesday.** A second team wants the tagger in their workspace too. A key that has to serve several workspaces needs the **Organization** scope. That choice carries a requirement: every Claude API request sent with such a key must identify its workspace through the `anthropic-workspace-id` header. I added a task to set that header on each call before we adopt an organization-scoped key.